**Conveying style and detail in an Agent Skill**

Describing a style in words is less clear to Claude than showing it, and the same holds for the level of detail expected. If the quality of an Agent Skill's output on Claude Platform hinges on seeing samples, the author should include sample inputs, each matched with its desired output, just as in ordinary prompting. Among common Skill authoring patterns, this one is named the examples pattern.